# Glossary: terms for handling tool calls on the Claude API

**`assistant` message.** Holds AI-generated content and `tool_use` blocks. Together with `user`, it carries tool traffic, since the Claude API has no special role such as `tool` or `function`.

**Client tool.** A tool that your code runs when Claude requests it.

**Content blocks.** The array elements inside a message, such as `text`, `image`, `tool_use` and `tool_result`.

**Invalid tool call.** An attempt by Claude to use a tool incorrectly, for instance by leaving out a required parameter.

**`is_error`.** An optional field on a `tool_result` block. Setting it to `true` covers two distinct cases. One is a tool execution error. The other is an invalid tool call.

**Pending server tool call.** A `server_tool_use` block that has no result block yet and shares a response with a client `tool_use` block. You follow up with a request whose user message has only the client `tool_result` blocks and whose `tools` array is unchanged. If Claude called the server tool directly, the API runs it on that request, and its result block is the first thing in the next response.

**Server tool.** A tool that Claude runs internally, such as web search.

**Strict tool use.** A feature enabled with `strict: true` on a tool definition. It makes the inputs that Claude passes to the tool follow the tool's schema.

**Tool execution error.** An error thrown by a client tool while it runs, such as a network error during a fetch of weather data.

**`user` message.** Holds client content and `tool_result` blocks.